Picking an Opus, Sonnet or Haiku model for a browser or desktop agent starts with the supported list. The single Haiku option is `claude-haiku-5-5`. Sonnet offers three: `claude-sonnet-5`, `claude-sonnet-5-5` and `claude-sonnet-5-6`. Opus offers four: `claude-opus-4-8`, `claude-opus-5`, `claude-opus-5-5` and `claude-opus-5-6`. These IDs are the ones from those three families that the SDK browser and computer toolsets support, in beta for Anthropic's Python and TypeScript SDKs.